**Get Plugin Usage (Claude API, organization analytics)**

Get Plugin Usage is an endpoint in the organization analytics part of the Claude API. It is called with the HTTP GET method at this path:

```
GET /v1/organizations/analytics/plugins
```

The endpoint reports usage on a per-plugin basis, and it covers two kinds of activity: installs and invocations. Its results describe a given day. Responses support pagination, which means that the list of plugins can be read in pages.